# Questions and answers on starting and maintaining a Zoom Contact Center Android integration

These answers follow the Android reference map in the Zoom plugin for Claude, found in the partner-built folder of anthropics/knowledge-work-plugins on GitHub. The map is an index of types, methods and deprecation notes for the Zoom Contact Center Android SDK.

**Which calls handle SDK initialization and context?**
Two do, and both are written on the `ZoomCCInterface` type: `ZoomCCInterface.init(...)` and `ZoomCCInterface.setContext(...)`. The map shows their arguments only as an ellipsis.

**Is `init(item)` the same entry as `ZoomCCInterface.init(...)`?**
No. The map places them in different groups. `ZoomCCInterface.init(...)` belongs to SDK initialization and context, and `init(item)` is one of the service lifecycle methods.

**What else counts as service lifecycle?**
Alongside `init(item)`, the group contains `login()`, `logoff()` and `fetchUI()`, for four methods in total. Of the four, only `init(item)` is shown with an argument.

**What listener types does the SDK have?**
The map names three: `ZoomCCServiceListener`, `ZoomCCChatListener` and `ZoomCCVideoListener`.

**Where should a developer look for deprecations?**
The map's advice is to review `deprecated.html` in each SDK version package, so the check applies version by version.

**Does the map recommend any defensive code?**
Yes. It advises keeping runtime guards, which are checks made while the app runs, for enum or value additions and for optional callbacks.